A recipe-planning app lets users pick a "quality tier", and each tier maps to a different Claude model. The developer never sets effort, the parameter that steers how much a model thinks, and assumes all tiers start from the same level.

They do not. On the Claude API the defaults and thinking modes are:

| Model | Thinking | Default effort |
| :-- | :-- | :-- |
| Claude Fable 5.2 | Adaptive (always on) | `high` |
| Claude Mythos 5.2 (verified organizations only) | Adaptive (always on) | `high` |
| Claude Opus 5.6 | Adaptive (always on) | `medium` |
| Claude Sonnet 5.6 | Adaptive (always on) | `medium` |
| Claude Haiku 5.5 | Adaptive | `medium` |

Adaptive thinking means the model decides how much to think. Claude Haiku 5.5 is the one model here without the "always on" mark. Setting effort explicitly keeps the tiers from silently inheriting different defaults.